**Calling List projects with curl**

List projects, `GET /v1/compliance/apps/projects` in Anthropic's Compliance API, defines two headers: `anthropic-version`, a string, and `x-api-key`, an optional string. The example call sets `anthropic-version` to `2026-10-21` and sends the key stored in the `ANTHROPIC_COMPLIANCE_API_KEY` environment variable as a bearer token in the `Authorization` header.

```bash
curl https://api.anthropic.com/v1/compliance/apps/projects \
    -H 'anthropic-version: 2026-10-21' \
    -H "Authorization: Bearer $ANTHROPIC_COMPLIANCE_API_KEY"
```